**Claude Enterprise owner here. Where do I add our Azure Key Vault key, how long does it take, and from when is data covered?**

In claude.ai, open the **Data and privacy** page under **Organization settings** and find **Encryption keys**. An Owner or Primary Owner adds the customer-managed encryption key (CMEK) there with **Add key**, a step that can't be undone.

After you enter the key details and click **Add**, the check can take up to 30 seconds. Success shows **Encryption key configured.**, and you click **Done**. Failure shows **The encryption key couldn't be added.**, in which case you find the cause and retry. The key protects data written from then on. Some features turn off or change for every user, so tell your users which ones.